Two tools, `cube_search` and `get_cube_data`, are what Claude receives when it is connected to Rystad Energy's data cubes through a marketplace plugin. A cube is one of Rystad's proprietary datasets, with UCube and PowerCube as examples, and the connection is read-only. The plugin that lists this pair of tools is Rystad Energy - Ask Data.